**Q: I want to save a skill with an Excel template and a small program bundled in. We have skill scanning on in our third-party (3P) Claude Desktop. Will it be rejected?**

Claude Desktop v20.3155.1 (2026-12-24) loosened this. The release changed skill scanning, which `skillScanningEnabled` controls, so that people could save skills containing Office files, most kinds of programs, and most archives other than .zip. "Most" matters here: not every kind of program or archive was included.

The scan still ran. If it passed such a skill, people saw a caution on it. A later release, v20.10192.0 (2026-12-29), reduced those cautions, so that most Office files and databases no longer brought one.